# Design note: running a mixed Claude Desktop fleet on `staggered`

**Context.** An organization's third-party (3P) deployment of Claude Desktop has macOS and Windows devices that are configured in several ways. The plan moves them to `staggered`, the slower release channel selected by the `releaseChannel` key.

**Placement of the key.** Each group gets the setting where its devices read it. Devices with an MDM profile limited to app-behavior keys receive `releaseChannel` in that profile, and this holds even if a bootstrap server or the admin console also serves them. Other devices that use a bootstrap server get the key from the server's response, which replaces the value in the profile that sets `bootstrapUrl`. For devices managed in the admin console, an administrator sets the **Release channel** on the **Telemetry & updates** page under **Organization settings**. Any remaining device that has no bootstrap server and no admin console, such as one whose MDM profile sets the inference provider, carries the key with the rest of that configuration.

**Advance notice to users.** The next release is usually knowable a week early. Anthropic aims to move `staggered` on Thursdays, choosing the newest `stable` release that has been out for a week or more, which is usually the one dated to the Thursday before in the changelog. Notices should allow the last part of the version number to differ, because `staggered` receives the fixed version if the release has been fixed since. As an example, v19.9903.0 and its fix v19.9903.1 came out one Thursday, and `staggered` moved to v19.9903.1 the Thursday after.

**Monitoring.** The day or the release can change, for example for a critical security fix, so administrators follow the changelog's RSS feed, which announces each release as it comes out.